An application running on `claude-sonnet-4-6`, `claude-sonnet-5`, `claude-sonnet-5-5` or `claude-sonnet-5-6` can give Claude modular packages of domain expertise that load on demand. So can one built on Haiku, using `claude-haiku-4-5-20251001` or `claude-haiku-5-5`. On the Opus side the supported IDs are `claude-opus-4-5-20251101`, `claude-opus-4-6`, `claude-opus-4-7`, `claude-opus-4-8`, `claude-opus-5`, `claude-opus-5-5` and `claude-opus-5-6`. All of these Sonnet, Haiku and Opus models support the feature named Agent Skills.